**Why an audit of older prompt text can add tokens**

An audit of instructions, skills and tool descriptions written for older models is one method of trimming a Claude API prompt. Its result is not always shorter everywhere. When a tool is under-described, the audit can lengthen that tool's description. For this reason the edits that come out of an audit get no presumption of being faster: time them in the same way as any other latency change.